User prompt logging in Claude Code telemetry is off unless an organization specifically opts in, because prompts may contain sensitive content. Anthropic describes logged prompts as a good way to understand everything users are trying to build, since not every unit of work is a pull request. Its examples are a site reliability engineer (SRE) troubleshooting an incident and a sales engineer generating sample data for a live demo. Those sessions produce no PR but still accelerate the teams' workflows.